**An upgrade times out on a big database**

A retailer's product-catalog agents have built up a large database. The upgrade command gives up waiting, and the developer's reflex is to run it again right away.

With self-hosted Claude Managed Agents on Kubernetes, that reflex can waste work. The migration, the database schema change that runs before the servers start, runs in a Job that continues after Helm times out. Another `helm upgrade` attempt restarts any index build that hasn't finished.

She should read the logs and check the Job's status first, with `$server` set to the server's Deployment name:

```bash
kubectl -n cma-server logs job/$server-migrate
kubectl -n cma-server get job $server-migrate
```

A log with no problem in it suggests that the large database might only need more time. In that case she waits until the Job finishes and then runs `helm upgrade` again. The same check applies when Helm hangs.